# How to Check Tag Resolution for a Claude Code Plugin in a Local Marketplace

This procedure is for someone whose Claude Code marketplace lists a plugin, `secrets-vault`, by a relative path such as `./plugins/secrets-vault`, while another plugin depends on it with the version constraint `~2.1.0`.

**1. Find out whether the marketplace folder is a git repository.** A marketplace added as a local folder path resolves constraints against that folder's git tags, provided the folder is a git repository. A plain folder has no tags, so Claude Code installs the dependency from whatever the folder currently contains.

**2. Tag the release.** Tags take the form `<plugin-name>--v<version>`. From the plugin directory, with an `origin` remote configured to receive the pushed tag, run:

```bash
claude plugin tag --push
```

**3. Install the dependent plugin, then list what resolved.**

```bash
claude plugin list
```

A dependency that was resolved from a tag appears with a 12-character commit suffix after its version, for example `2.1.0-8713c5b11005`.

**4. Compare the range with the tag name.** For a tag-resolved dependency, Claude Code checks constraints against the tag's version instead of the `version` in `plugin.json`. This holds even if the manifest at that commit still carries an older number. A mismatch is worth watching for when tags are made by hand with `git tag secrets-vault--v2.1.0`, because keeping the `version` in `plugin.json` and in the marketplace entry in sync is then your own job.

**5. Install again after moving a tag.** Force-moving a tag to a different commit doesn't leave new installs on old files. The next install fetches the content of the commit that the tag now points at, and a stale cached copy isn't reused.